**Cutting off Microsoft Graph access within minutes in Claude Desktop**

An administrator who disables an account or revokes a user's sessions in Microsoft Entra can have the user's Graph tokens fail within minutes, even though those tokens otherwise last up to about 28 hours. The same tokens are also refused from outside the network where the tenant enforces a Conditional Access policy of the IP named-location or Global Secure Access compliant-network kind. These are Continuous Access Evaluation-capable tokens. The local Microsoft 365 connector in Claude Desktop on 3P (version 1.49585.0 or later) requests them when its entry's `continuousAccessEvaluation` field is `enabled`, the default.